An owner who is unaware that data is missing will trust a forecast completely, whereas one who is told can judge the number. For that reason the list of unavailable systems is ranked above the list of systems used. Both have to appear, because these forecasts go to lenders, and a phrase such as "based on QuickBooks and Shopify payouts through Jul 27" is what makes one defensible. This reporting rule for Claude is set by cash-flow-snapshot, a skill in Anthropic's small-business plugin.